**Bash input redirection (`< file`) permission checks in Claude Code**

Input redirections such as `< file` in Bash commands became permission-checked in Claude Code 2.1.232 (August 13, 2026), on all platforms, in the same way as their argument spellings. The change lasted one release. Claude Code 2.1.233 (August 14, 2026) reverted it and stated that a narrower version would return in a later release.